A developer building a nightly inventory check for a bike shop created a run, then watched it sit there doing nothing. He would prefer a single request that both sets things up and starts the work.

A Claude Managed Agents session can start in two ways. In the two-step path, creating the session provisions the sandbox and leaves it `idle`, and work begins only when an event is sent. That explains his waiting run. In the one-call path, he passes `initial_events` on create, up to 50 `user.message` or `user.define_outcome` events, and the session is created already `running`.

The create fields are `agent`, `environment_id`, `title`, `vault_ids[]`, `resources[]`, `initial_events[]` and `budget`. The `agent` field accepts an id string, an overrides object, or a pinned object that fixes a version:

```
{"type":"agent","id":…,"version":N}
```